**Q: I assumed a control chart in claude-for-manufacturing should be built from the consolidated dataset, since that's the cleaned-up data. Isn't it the better input?**

Not for that job. The plugin's contract says the consolidated dataset, emitted by the `data-consolidate` skill, is not authoritative for a value as recorded rather than as normalized. Two things happen during consolidation that matter here: the normalization ladder rewrites keys, and the joined view may have moved a row into one of the mismatch classes that label join failures. A computed control chart needs the measurement the way the gage wrote it. For that reason the `root-cause-capa` and `ncr-writeup` skills read the raw quality export when they need recorded values, and rely on the dataset for which records belong together.